Zero inherited failures when the original suite is re-run on the original code, plus a pass on every test in the parity referee, is what it takes to call behavior matching finished, and the report has to record both counts. A redesign migration that has no inherited suite instead needs a human's sign-off on the scenario list of the parity referee that was built for it. The Claude Code Migration Kit makes these conditions explicit as the done-gate of Step 6.